Consider an executor model on the Messages API whose advisor tool (beta) is defined with a `max_uses` of 2. Its third request for guidance within the turn gets no advice, and neither does a fourth: each one comes back with `error_code: "max_uses_exceeded"`. Size is a different kind of limit. If the transcript that the advisor model has to read is larger than that model's context window, the tool result's code is `prompt_too_long`. Neither error fails the request.